**Q: Teachers always ask me where ideas come from. Did Anthropic invent the framework behind the pK-12 Train the Trainer course?**

The framework is credited to two professors. AI Fluency for pK-12 Train the Trainer, a Claude Academy course created by Anthropic and the American Federation of Teachers, is based on the AI Fluency Framework. That framework was developed by Prof. Rick Dakan of Ringling College of Art and Design and Prof. Joseph Feller of University College Cork. When your teachers ask about origins, you can name Dakan and Feller for the framework and the two partner organizations for the course.